Imagine that a preserved-thinking audit on Claude Fable 5.1 finds three places where a harness rewrites earlier turns, and only two get fixed. The third still produces prefix mismatches, where a thinking block no longer agrees with the history sent to the Claude API. A strict setting would turn those mismatches into failed requests in live traffic. As long as any measured cause stays unfixed, production should therefore never set `prefix_mismatch_behavior` to `"error"`.